Clicking a mouse button, holding or releasing the left button, and hovering the cursor are separate tools in the Claude Messages API. Clicks are handled by `left_click`, `middle_click` and `right_click`; pressing and letting go by `left_mouse_down` and `left_mouse_up`; hovering by `mouse_move`. All six belong to the `computer` toolset, and each one has a dedicated tool use block type. A right click, for instance, is a `ComputerRightClickToolUseBlock`, which carries these two fields:

```
name: "right_click"
toolset_name: "computer"
```